**Shared wrapper sets sampling options on every call. Problem for `claude-sonnet-5-6`?**

It can be. Sampling parameters, the settings that adjust how a model picks its output tokens, can cause a 400 error on Claude Sonnet 5.6. With a wrapper that attaches them to every Claude API request, each call routed to this model carries that risk, even when the calling code never mentions sampling.

Open the wrapper, list the sampling values it adds, and check them against the "Request requirements" heading of the Claude Sonnet 5.6 migration guide. While you are in that code, look for prefill and forced tool use too, because both belong to the same group of settings that can produce a 400 on Sonnet 5.6.